"The Lavender + Sage three-pack was your top seller, accounting for roughly a third of units." This line from a sample monthly summary tells a candle maker exactly which item led sales in the month of the Spring Collection launch. Naming that product, where a vaguer summary would mention only "top sellers", is listed as one reason the narrative works. The guidance comes from the profit-and-loss narrative example in the month-end-prep skill, part of the Small Business plugin by Anthropic.